The macOS Meeting SDK troubleshooting guide belongs to the Zoom plugin, a Claude plugin for planning, building and debugging Zoom integrations that lives at `partner-built/zoom-plugin` in the anthropics/knowledge-work-plugins GitHub repository. Titled "macOS Common Issues", the guide sorts problems into four categories: join/start flow errors, delegate callback gaps, custom UI regressions and version drift. Each category comes with a short list of checks to run.